**Q: My TypeScript agent uses the `AskUserQuestion` tool. What does the result look like once the person answers?**

In the TypeScript Agent SDK, the result has the type `AskUserQuestionOutput`, exported from `@anthropic-ai/claude-agent-sdk/sdk-tools`. It returns both the questions that were asked and the user's answers.

The `questions` array has one entry per question, each with `question`, `header`, `options` and a boolean `multiSelect`. Every option carries a `label` and a `description`, and may carry a `preview`. The `answers` field is a `Record<string, string>`. Three more fields are optional: `response`, `annotations` and `afkTimeoutMs`.

```typescript
import type { AskUserQuestionOutput } from "@anthropic-ai/claude-agent-sdk/sdk-tools";

function logResult(out: AskUserQuestionOutput) {
  for (const q of out.questions) console.log(q.header, q.question, q.multiSelect);
  console.log(out.answers);
}
```